# How to write up a small or medium result set

These steps follow the knowledge-synthesis skill of the enterprise-search plugin, published in Anthropic's knowledge-work-plugins GitHub repository. The skill instructs Claude on combining search results from several company tools into one answer. The steps begin after results have been deduplicated, clustered and ranked.

1. **Assess confidence.** Step 4 of the skill's workflow treats confidence as freshness × authority × agreement.
2. **Write the narrative.** Step 5 produces a narrative answer with attribution. Open with the answer rather than the search process, synthesize instead of listing raw results, and put related items from different sources together.
3. **Choose the detail level.** Step 6 matches the format to the result count.

With 1-5 results, no summarization is needed. The user gets everything, with each result presented in context:

```
[Direct answer synthesized from results]

[Detail from source 1]
[Detail from source 2]

Sources: [full attribution]
```

With 5-15 results, group by theme and summarize each group. Name the top 3-5 most relevant sources, and state how many items were found and where:

```
[Overall answer]

Theme 1: [summary of related results]
Theme 2: [summary of related results]

Key sources: [top 3-5 most relevant sources]
Full results: [count] items found across [sources]
```

Several of the skill's anti-patterns apply at this stage. Do not include an irrelevant result merely because it matched a keyword, and do not let methodology explanation bury the answer. Attribution must not be omitted, and the summary must not be so aggressive that useful detail disappears.